A desktop note-taking app lets users pick among Claude models, and its developer maintains a hand-typed table of what each one can handle. Whenever a model is added, someone copies numbers from a web page into the code, and a typo once recorded the wrong output ceiling for Claude Haiku 4.5.

The Models API is the fit here. It lets a program query a model's limits and capabilities, including those of Claude Haiku 4.5, so the app can ask Claude Platform in code and drop the manual transcription. The developer can have the app look up Claude Haiku 4.5, whose Claude API model ID is `claude-haiku-4-5-20251001`, and build the picker from the result. As a sanity check, the published figures for Claude Haiku 4.5 are a 200K-token context window and 64K tokens of max output.